**Decision guide: gaps and traps in a supplier bid**

Claude for Manufacturing's supplier-quote-request skill tells Claude how to treat bids that are vague, incomplete or misleading at first glance. Each case below gives the prescribed handling when the bid is recorded (step 11) or compared (step 12).

**Is the lead time vague, such as "about a week"?** It is not a lead time from a named event. Keep the supplier's words and leave the split fields null. In the comparison, a missing lead time is not the fastest.

**Does the bid ignore the quality clauses?** Record `not_stated`. Silence is never acceptance.

**Is the currency missing, or different from another bid's?** An unstated currency is null and is never assumed. Bids in different or unstated currencies stay as stated, with no conversion, and are not ranked against each other.

**Did the supplier skip a requested quantity break?** Leave the break on the record with null values, because that gap is the one a buyer most needs to see.

**Is there no tooling price?** The rule is "absent is not zero", so it reads *not stated*, not $0.

**Does any bid carry tooling?** Add a First-order total column, extended price plus one-time tooling, labelled *includes one-time tooling*. It reveals the bid that wins per piece and loses once tooling is counted.

**Is the MOQ (minimum order quantity) above the break quantity?** Flag that row. The quoted price does not buy that quantity.

**Does the bid name a supplier missing from the candidate list?** Ingest it, mark it `not_confirmed_approved`, and flag it.

**Has a supplier not answered at all?** List it below the tables with days past due. Every off-format bid is listed there too, with the unsupplied fields from `fields_missing`.